The only person with admin rights at a regional museum is away for two weeks. Meanwhile, a part-time developer has to work out why the Claude-powered exhibit guide gives visitors errors, and his account lacks the Admin permission.

He can start today with OpenTelemetry SDK tracing. It requires no permission: he installs the Anthropic SDK and registers a tracer provider in the guide's code. That records Messages API requests, token usage, and client tools run by the tool runner. API tracing, in which the Claude API itself emits spans (single steps of a request), has to wait, because it requires the Admin permission. Having SDK tracing in place does not lift that requirement, since the combined setup needs Admin as well. Once the administrator returns, she can add a destination in the Claude Console or with the Admin API.